**Giving several MCP Apps on one server different icons**

A server that offers more than one MCP App, such as a board and a calendar, gets a single shared icon in Claude if it declares one only in `serverInfo`. Separate icons come from declaring an image on each tool that opens an app, and Claude prefers that image over the server-wide one. Declared icons aren't offered in every organization or conversation. The place for a per-app declaration is the tool's `icons` list in the `tools/list` result.